**Q: I'm new to Zoom webhooks. How would my server hear about meetings starting and ending so I can track usage for billing?**

The "Minutes Calculation for Billing" guide in the partner-built Zoom plugin (anthropics/knowledge-work-plugins) tracks Meeting SDK usage with an Express route at `POST /meeting-webhook`. The route parses the body with `express.json()`, reads `event` and `payload`, and switches on the event name. It handles four events: `meeting.started`, `meeting.ended`, `meeting.participant_joined` and `meeting.participant_left`. After the switch, it responds with HTTP 200.

```javascript
app.post('/meeting-webhook', express.json(), (req, res) => {
  const { event, payload } = req.body;
  switch (event) {
    case 'meeting.started':
      handleMeetingStarted(payload);
      break;
    case 'meeting.ended':
      handleMeetingEnded(payload);
      break;
    case 'meeting.participant_joined':
      handleMeetingParticipantJoined(payload);
      break;
    case 'meeting.participant_left':
      handleMeetingParticipantLeft(payload);
      break;
  }
  res.status(200).send();
});
```